**Q: What kinds of content does Claude for Manufacturing strip out of an 8D before a customer sees it?**

Six kinds. The redaction reference of the root-cause-capa skill in Anthropic's Claude for Manufacturing plugin lists the categories of internal 8D content (an 8D being the root-cause and corrective-action report) that must not leave the company:

1. Cost
2. Other customers
3. Internal process detail
4. Supplier identity
5. Personnel
6. Other findings

The last category means unrelated NCRs, or nonconformance reports, that turned up during the history search. They are left out of the customer version along with the other five categories.